**Worked example: reading a compaction summary**

Compaction replaces an agent's conversation history with a model-written summary once token usage passes a threshold. This example examines the first summary from the Claude Cookbook tutorial "Automatic context compaction" (November 24, 2025). The tutorial used SDK-based compaction, set through `compaction_control` on `client.beta.messages.tool_runner` in the Anthropic Python SDK. Server-side compaction is the recommended choice for Opus 4.6.

The agent was working through five support tickets with seven steps each: fetch, classify, research, prioritize, route, draft and complete. No custom `summary_prompt` was supplied. The summary Claude produced in that run had six parts: a task overview, completed tickets, the ticket in progress, next steps, key knowledge learned and remaining work.

*Finished tickets shrank to short records.* The full tool results and drafted reply were gone, and six fields remained:

```
**TICKET-1 (Chris Davis) - COMPLETED**
- Issue: Account locked, unlock email link not working
- Category: account
- Priority: high
- Team: account-services
- Status: resolved
- Response: Provided guidance on checking spam folder, link expiration (1 hour), and requesting new unlock link
```

*The open ticket kept its exact position.* For TICKET-3, the summary listed steps 1 and 2 as done, steps 3 through 7 as remaining, and marked two fields as "Priority: NOT YET SET" and "Team: NOT YET ASSIGNED". From that state Claude finished the ticket after the history was cleared and moved on to the later ones.

*Reusable findings got their own heading.* Under "Key Knowledge Base Info Learned", the summary noted that password reset links expire in 1 hour and that refunds take 5-7 business days. Those facts remained available for later tickets although the search results that produced them had been discarded.